"Reworded the system prompt" tells a reviewer that something changed in a Claude-powered app, but gives no grounds for merging it. A developer deciding whether to accept a diff produced by eval hill-climbing needs a precise explanation of how every individual edit improves the app. Supplying those reasons, and so earning enough confidence for a merge, is the purpose of the final `/claude-api hillclimb` report.